**Output offloading: preview, path, file**

Output offloading is the Claude Managed Agents behavior that applies when a tool returns more than 100,000 characters. It happens automatically and has three parts:

1. The complete output is saved to a file in the sandbox.
2. The agent is given a truncated preview and the path of that file, not the whole result.
3. The agent can use the built-in `read` tool on the path to see everything.